# Recipe: Turning a User List into Query Filters with the Claude Compliance API

**Goal.** Collect the `user_...` IDs of an organization's members and reuse them in other Compliance API queries.

**Ingredients.** You need the organization's `uuid` from List organizations and a Compliance Access Key. The users endpoint demands the `read:compliance_user_data` scope, as do the user-preference and group-member endpoints. A key limited to `read:compliance_org_data` receives 403 Forbidden here, so create the key with both scopes when it will enumerate the directory.

**Fetch.** Set `ORG_UUID` to the `uuid` and run this cURL command:

```bash
curl --fail-with-body -sS -G \
  "https://api.anthropic.com/v1/compliance/organizations/$ORG_UUID/users" \
  -H "x-api-key: $ANTHROPIC_COMPLIANCE_ACCESS_KEY" \
  -H "anthropic-version: 2026-10-21" \
  --data-urlencode "limit=500"
```

Members arrive in ascending order of organization join date. The fields are `id`, `full_name`, `email`, `organization_role`, and `created_at`.

**Select.** Compare the list with your own external records, as a typical eDiscovery flow does. If you also select by role, note what `organization_role` covers: the built-in membership level in this one organization, which is `admin`, `billing`, `claude_code_user`, `developer`, `managed`, `membership_admin`, `owner`, `primary_owner`, or `user`. It says nothing about custom role-based access control assignments. Those are independent and come from List roles.

**Reuse.** Feed the chosen IDs into chat and project queries. The parameter name varies by endpoint. The Activity Feed takes them in `actor_ids[]`, while chat and message retrieval and the remote session list take them in `user_ids[]`.